**Code review: a backup check for self-hosted Claude Managed Agents on Docker Compose**

A teammate proposed a runbook for testing the database backup of a self-hosted Claude Managed Agents stack. Its core command, run in the Compose directory, creates a second database and loads the encrypted backup into it:

```bash
docker compose exec -T postgres sh -c 'psql -U "$POSTGRES_USER" -d postgres \
    -c "DROP DATABASE IF EXISTS ${POSTGRES_DB}_restored" -c "CREATE DATABASE ${POSTGRES_DB}_restored"' \
  && age -d -i cma-backup.agekey cma_server-<old-version>.dump.age \
 | docker compose exec -T postgres sh -c 'pg_restore -U "$POSTGRES_USER" -d "${POSTGRES_DB}_restored" --no-owner --exit-on-error'
```

**Comment 1.** The command is correct. The note telling readers to fill in `$POSTGRES_USER` and `$POSTGRES_DB` should go, because the container sets both. Only the backup and key paths need replacing.

**Comment 2.** The runbook stops the stack first. Remove that step; the stack stays running during this test.

**Comment 3.** State the pass condition. Good output shows `DROP DATABASE` and `CREATE DATABASE` and no error following them. If an error appears, fix what caused it and run the identical command again.

**Comment 4 (blocking).** The draft starts a server on the `_restored` database as a smoke test. Delete this. That server would rerun the turns that were unfinished in the backup, calling our inference provider and MCP servers. On a deployment that uses the Files API, it could also delete stored files.

**Comment 5.** Add the cleanup:

```bash
docker compose exec -T postgres sh -c 'psql -U "$POSTGRES_USER" -d postgres -c "DROP DATABASE ${POSTGRES_DB}_restored"'
```